**The computer use resolution limit on Claude Sonnet 5**

Computer use lets Claude Sonnet 5 operate a user interface from images that the application sends, and it is not tied to one fixed image size. The capability works across resolutions until it reaches its maximum, which is 2576px / 3.75MP. That figure marks the upper boundary only, so a developer can pick a smaller resolution beneath it, such as 1080p or 720p.